**What actually happens when a user clicks sign-in with Workforce Identity in Claude Desktop on 3P? Our security team wants the token path.**

With in-app Workforce Identity sign-in for Google Cloud's Agent Platform (formerly Vertex AI), there are three steps. First, Claude Desktop on 3P opens the system browser and runs an authorization-code flow with PKCE against your organization's identity provider (IdP). Second, it takes the ID token that the IdP returns and exchanges it at `sts.googleapis.com` for a Google Cloud access token. Third, it keeps the IdP's refresh token on the device, encrypted with the operating system's secure storage. One variation exists: with Microsoft Entra ID on Windows or macOS, the sign-in can go through the OS identity broker in place of the browser, and the exchange at `sts.googleapis.com` stays the same.